A call to `client.Files.Upload` needs only a context and an `anthropic.FileUploadParams` value with its `File` field set in order to perform a basic upload to the Claude Files API. The Go example below opens `upload_me.txt`, schedules the close with `defer`, and uploads the content as plain text. It returns the file's metadata in `meta` along with an error value.

```go
f, _ := os.Open("./upload_me.txt")
defer f.Close()

meta, err := client.Files.Upload(ctx, anthropic.FileUploadParams{
    File: anthropic.File(f, "upload_me.txt", "text/plain"),
})
```

The Files API is out of beta; this form requires Claude API Go SDK 1.65.0 or later.